# Retrospective: the bottleneck we built into our Claude Fable 5.1 coding agent

**Background.** Our agent uses Claude Fable 5.1 as a lead agent, the model instance that plans a coding task and delegates parts of it to subagents. The harness is our code around the model: it executes tool calls and assembles the conversation.

**What went wrong.** We wrote delegation like an ordinary function call. The lead started a subagent, and the harness gave it nothing to act on until that subagent was done. During a refactor, the lead sat idle while a subagent ran the test suite, although unrelated files still needed edits. Forcing that stop is a pitfall with Claude Fable 5.1, since on coding tasks a lead that can continue has a lower average time to completion.

**What we changed.** We adopted the three-part pattern for non-blocking delegation:

1. Starting a subagent now returns right away.
2. Finished results reach the lead in later `user` messages.
3. The lead has its own tool for waiting on a result.

**What we told stakeholders to expect.** On coding tasks, the gain from this pattern is in time. Quality, token usage, and cost stay similar, so we did not present the change as a way to cut spending or improve the code.

**A caveat for whoever watches the logs.** Claude Fable 5.1 frequently waits even when the harness permits it to move on. Some runs will therefore look much like they did before. The saving comes from the runs in which the lead takes up other work, which is why it shows in the average.